# Decision Guide: Continue or Exit After Research Only Mode

Research Only mode in the clinical-trial-protocol skill of Anthropic's anthropics/healthcare repository ends with a choice between generating the full protocol and stopping to read the research summary.

**What the completion message shows.** Under "RESEARCH COMPLETE", the skill reports the number of similar trials found, the recommended pathway, the number of FDA guidance documents identified and the recommended study design.

**What the saved summary adds.** The file `waypoints/research_summary.md` follows a template that opens with an intervention overview covering type, indication, description and mechanism of action. It continues with similar clinical trials, the FDA regulatory pathway, FDA guidance documents, study design recommendations, key insights and recommendations, and next steps.

**What lies behind the design line.** The completion message gives only the recommended design. In the summary, the study design recommendations extend to a suggested study type (RCT and single-arm are the template's examples), a phase recommendation, suggestions for primary endpoints drawn from similar trials, and preliminary sample size considerations.

**The two options.**

- Choose option 1 to move straight to protocol drafting. The skill sets `execution_mode = "full_protocol"` and starts from Step 2, covering steps 2-5, because Steps 0 and 1 are already complete.
- Choose option 2 to read the summary first. The skill displays "✓ Research summary saved. Restart the skill anytime to continue with protocol generation." and exits.

Whichever option is taken, the skill's README warns that its protocols are preliminary, do not constitute official FDA or IRB determination or approval, and do not substitute for professional biostatistician review, FDA Pre-Submission meetings or legal review.